**Practice problems: Access Transparency edge cases**

Background for all four problems: Access Transparency records human views of an organization's covered content by Anthropic personnel, as `anthropic_access` activities in the Compliance API Activity Feed.

**Problem 1.** An organization with the feature enabled uploads documents with the Files API and submits jobs to the Message Batches API. Are views of that data recorded?

*Answer:* No. Coverage extends only to APIs and features eligible for zero data retention (ZDR). Both of these APIs are outside ZDR, as are Anthropic-hosted stateful applications. For any other feature, check the feature eligibility table in Anthropic's data retention guide.

**Problem 2.** An organization has Enterprise Data Controls and three Claude Platform workspaces. It took the steps that turn on Access Transparency in one of them. What do the other two get?

*Answer:* No records. With Enterprise Data Controls or Enterprise Frontier Safeguards no request is needed, but the feature turns on workspace by workspace, after certain steps are taken in each.

**Problem 3.** The same organization also uses Claude Models on Google Cloud. Can the feature turn on automatically there?

*Answer:* It depends on the offering. On the Anthropic managed offering it can, per workspace, just as on Claude Platform and Claude Platform on AWS. The Google managed offering is partner-operated and not covered, like Amazon Bedrock; refer to that platform's transparency controls.

**Problem 4.** One event was recorded a week before the organization's transparency log was created, another a week after. Which can be checked against the log?

*Answer:* Only the later one. The transparency log (beta) is signed, append-only and verifiable independently of Anthropic's serving systems, but it holds only events recorded after its creation.